To keep the Agent SDK runtime of the anthropics/commerce-agents merchant agent from falling behind the core, its tests compare what it registers with the core definitions. The tools it exposes are matched to `merchant_agent.tools.registry`, and the subagent's tools are matched to `ANALYSIS_READ_TOOLS`. No API key or other credential is required, as a scripted client exercises the tools within the same process. The suite for `merchant_agent_sdk` is run with:

```bash
pytest merchant-agent/runtime-agent-sdk/tests
```